A federation issuer for Okta registers the Okta custom authorization server with Anthropic for Claude API Workload Identity Federation. It uses the server's URL and discovery mode. Anthropic reads Okta's `.well-known/openid-configuration` discovery document and fetches the JWKS (JSON Web Key Set) from the `jwks_uri` advertised there.

```json
{
  "name": "okta-prod",
  "issuer_url": "https://acme.okta.com/oauth2/aus1a2b3c4d5e6f7g8h9",
  "jwks": { "type": "discovery" }
}
```